`hints` is the optional array of `ModelHint` objects inside MCP's `ModelPreferences`, which guides model selection for sampling. If it contains several hints, the client MUST evaluate them in order, so that the first match is taken. The client SHOULD rank hints above the numeric priorities (`costPriority`, `speedPriority`, `intelligencePriority`), yet it MAY still use those numbers to select from ambiguous matches. Both types are deprecated as of Model Context Protocol version 2026-07-28.